Once in any 30-day period is the most often a platform should change a customer's user profile under Enterprise Frontier Safeguards (EFS), and the expectation is that it doesn't change at all. Handing an existing profile to a second customer is ruled out as well, so a new customer needs a profile of their own. The reason for that ban on reuse is the scope of the EFS eligibility mark, which applies to a single customer.